Two questions settle whether to prompt Claude to reason step by step. First, does the task call for the kind of in-depth thinking that a person would have to work through? Second, what does the technique mean for latency? Weighing latency alone is incomplete, because it ignores whether the task's complexity warrants the technique at all. These are the two key factors for using chain-of-thought (CoT) prompting, as given by a reference answer in the Claude Cookbook's retrieval augmented generation guide of July 2, 2024.